**A `compaction` block arrives while an async tool is unfinished**

When an async tool call hasn't finished at a `compaction` block, the conversation has to leave its message thread for a while. The next request to the Claude Messages API omits `thread` and contains everything: the earlier messages are retained, and the block is placed after them. One setting stays in the request, namely the `compact_20260112` edit. This procedure applies to threads in the `message-threads-2026-08-12` beta that send that edit in the single form permitted on a thread.